**Q: Is a model's "context window" just everything it learned during training? I see the term all over the Claude docs.**

No, those are two different things. The training corpus is the large body of data that a language model was trained on. The context window is the amount of text that the model can look back on and reference while it generates new text. A good way to think of it is as the model's "working memory": the text available for reference during the generation at hand. The term is a general language model concept and is not unique to Claude, so the same distinction between training data and context window holds when you read about other models.